# How to list sign-in and access-control changes with the Compliance API

The Compliance API endpoint `GET /v1/compliance/activities` accepts an `activity_types[]` filter, which narrows the feed to the activity types you name. It cannot be combined with `exclude_activity_types[]`.

**1. Add the single sign-on (SSO) types.** Setup and connection state are covered by `org_sso_add_initiated`, `org_sso_connection_activated`, `org_sso_connection_deactivated`, `org_sso_connection_deleted` and `org_sso_toggled`. Provisioning and mapping changes are covered by `org_sso_group_role_mappings_updated`, `org_sso_provisioning_mode_changed`, `org_sso_scim_welcome_email_toggled`, `org_sso_seat_tier_assignment_toggled` and `org_sso_seat_tier_mappings_updated`.

**2. Add the identity provider (IdP) connection types.** `org_idp_connection_created` means a connection was added to the parent organization, and `org_idp_connection_updated` means its settings changed. `org_idp_connection_deleted` means the connection was removed from the parent organization together with the settings that referenced it.

**3. Add the other security controls.** IP restrictions produce `org_ip_restriction_created`, `org_ip_restriction_updated` and `org_ip_restriction_deleted`. Toggling the magic link second factor produces `org_magic_link_second_factor_toggled`. Adding a Microsoft Purview sensitivity label to the organization's list of blocked labels, or removing one, produces `org_purview_sensitivity_label_updated`. When an organization admin revokes a member's trusted devices, which also signs the member out of all active sessions, the type is `org_user_trusted_devices_revoked`.

**4. Send the request.** This shortened example names one type from each group:

```http
GET /v1/compliance/activities?activity_types[]=org_sso_toggled&activity_types[]=org_idp_connection_deleted&activity_types[]=org_ip_restriction_updated
```

**5. Read every page.** A page can contain fewer than `limit` activities while `has_more` is still `true`, so continue paging until `has_more` is `false`.